Used to configuring Claude Code through files, Rafael searches `settings.json` for a key that would change his project's instructions. He finds nothing that applies.

A Claude project, from the Projects public beta on Pro, Max, Ultra, Team and Enterprise plans, is an ongoing conversation where Claude coordinates related work across threads. Its settings aren't in `settings.json`. You change them at claude.ai/code or in the desktop app.

Rafael can open **Project settings** in two ways: from **Settings** in the project's sidebar menu, or from the gear in the project header. Settings save as he changes them. When he edits a text field, such as the goal or the instructions, the field shows **Save changes** and **Discard** until he leaves it, so he can keep or drop the wording he typed.